**Q: We're building a tool that sets up Zoom video channels, fills them with content and controls who has permissions on them. Which classic OAuth scope covers all of that?**

Look at `video_mgmt_channels:write` and its counterpart `video_mgmt_channels:write:admin`, both described as "Manage video channels" in the classic OAuth scopes reference of the Zoom plugin in Anthropic's knowledge-work-plugins repository. Each is associated with the same eleven APIs:

- Channels: Create a channel, Update channel, Delete channel, Channel actions
- Permissions: Create channel permissions, Update channel permissions, Delete channel permissions
- Videos: Add channel videos, Delete channel videos
- Playlists: Add channel playlists, Delete channel playlists

The APIs for viewing, such as List channels and Get channel details, are listed under the `video_mgmt_channels:read` scopes rather than these.